**Q: Aren't the threads in a Claude Managed Agents workflow run sandboxed from one another? I have two reviewers assessing the same design proposal and assumed neither could see the other's notes.**

Their conversations are separate, but their disk isn't. In Claude Managed Agents (beta), each thread has its own context, while all threads of a dynamic workflow run share the session's container and files. If reviewer A saves notes, reviewer B can open them.

Independence therefore has to come from the prompts. When you review the workflow the agent wrote, find any agents meant to judge independently and check that their prompts keep them away from each other's files. If a prompt says nothing about it, that is the gap to fix.